A machine with Node.js 18 or later meets the runtime requirement for Anthropic's Claude Agent SDK demos, and so does one with Bun installed. Besides the runtime, you need an Anthropic API key, issued through console.anthropic.com. Those are the listed prerequisites for the applications in `anthropics/claude-agent-sdk-demos`, a repository whose demos are meant for local development rather than production or large-scale use.